**`ZOOM_CLIENT_ID` and `ZOOM_CLIENT_SECRET` for Zoom RTMS**

`ZOOM_CLIENT_ID` and `ZOOM_CLIENT_SECRET` are two of the standard `.env` keys listed in the RTMS environment-variable reference of the partner-built Zoom plugin for Claude (anthropics/knowledge-work-plugins). According to that reference, both are required in OAuth mode, and both are used for RTMS subscription and authentication in Meetings/Webinars mode. Their values come from Zoom Marketplace, under the OAuth app credentials.

```
ZOOM_CLIENT_ID=
ZOOM_CLIENT_SECRET=
```